Transcription depends on audio, while a meeting bot usually has no video of its own to send. For those two reasons, the C++ join code in the partner-built Zoom plugin's Linux Meeting SDK bot guide leaves audio on and turns video off when the bot enters a Zoom meeting. The fields that express this choice are `isAudioOff`, set to false, and `isVideoOff`, set to true.

```cpp
JoinParam4WithoutLogin& param = joinParam.param.withoutloginuserJoin;
param.isVideoOff = true;
param.isAudioOff = false;
```